A software agency built a property-management assistant for a client and saved months of conversations, complete with the model's reasoning blocks. The agency now wants to resume those conversations through the client's own separate account.

If the conversations came from Claude Haiku 5.5, the account matters. Its `thinking` blocks, which carry the model's reasoning in Claude API responses, work only in the account that produced them or in an account linked to that one. An unrelated account can't use them. The developer should replay each stored conversation through the account that produced it, so recording the originating account with every saved conversation is a practical step. This behavior is a change from Claude Haiku 4.5, and it matters only to applications that store conversations and replay them through a different account.